Difficulty or volume: a developer combining a frontier model with a lower-cost model on Claude Platform can ask which of these triggers the handoff. Where the thing to hand over is a tough judgment call, the fitting design escalates it, and the roles are executor and advisor. Where the thing to hand over is a large quantity of work, the fitting design delegates it to cheaper models, and the roles are orchestrator and workers.